Before credits are spent on generation, the user needs every parameter of the job in view together, which a subset of 4 options does not provide. The plan summary is therefore written out on purpose as long, structured prose, and the clickable `AskUserQuestion` tool is not used for it. This summary is called Gate 1, and the instruction to Claude appears in `confirmation-rules.md`, the confirmation-rules reference of the QuickDesign skill in the quickdesign plugin of anthropics/claude-plugins-community.